**Who makes the Google Tag Manager plugin in the Claude marketplace, and has anyone checked who they are?**

The plugin is called Google Tag Manager Skills by PaidSync.ai, and it is made by PaidSync. In the Claude marketplace it is filed under two categories, Marketing and APIs. Its developer tier is Verified, and the marketplace explains that "Verified plugins come from developers whose identity Anthropic has verified." So Anthropic has confirmed the identity of PaidSync as the developer. The plugin bundles a PaidSync connector and a set of skills for auditing, checking, building, reviewing and cleaning up Google Tag Manager containers.